**Q: I assumed every Claude model was interchangeable for a quick trial. Is there anything I have to look up before pointing my eval at Claude Fable 5.2?**

Yes, there is one check to make first. Some Claude models have data retention requirements, and Claude Fable 5.2 is one of them. Look up a model's requirements before you try it, which means before the first trial and not only before a production rollout.

Make this the first step whenever you add a candidate to a model comparison on the Claude Platform. After that, proceed with the usual evaluation: run the model on your own tasks and compare it with the other candidates on cost per completed task.